Two days before a test deployment, a backend developer at a logistics firm is uneasy about the WhatsApp integration he inherited. He is not sure that the access rights are correct, that the endpoint receiving WhatsApp's callbacks is designed well, or that his code deals properly with message statuses. He wants a review before it goes to staging.

The Claude marketplace lists a plugin by Automations.app called WhatsApp Business Skills, and one of its skills, `whatsapp-cloud-api-readiness`, addresses this checkpoint. Its listing says that it reviews WhatsApp Cloud API setup, permissions, webhook design, status handling and staging readiness. Each of the developer's doubts appears there: access rights fall under permissions, the callback endpoint under webhook design, and message statuses under status handling. He installs the plugin with the "Add to Claude" button on its marketplace page, which brings the skill with it.